Will the integration need a rewrite? That question is holding up a decision at a food-truck point-of-sale company, whose menu-update agent runs on Anthropic's hosted Claude Managed Agents and may move to the company's own server.

With self-hosted Claude Managed Agents, your server is the same service run by you, with its own database. It has the same API as the hosted service, which is the service as Anthropic runs it. As a result, the SDK and the `ant` CLI work with your server, and the rest of the Managed Agents documentation applies to it. What the team learned about agents, sessions, and events carries over.

The match has exceptions, since some features exist only on the hosted service. Before deciding, the team should list the features that its menu agent relies on and check them against the documented differences from the hosted service.